If an MCP server's skills are missing from a Claude Code session in the Claude Desktop app, check where the server comes from. A Desktop extension cannot supply them, and a claude.ai connector cannot supply them in an SSH session or a WSL session. The remaining unsupported group consists of servers configured in the file `claude_desktop_config.json`.